A technical writer has been asked to review her team's troubleshooting guide for broken builds and wants a layout to compare it with. A colleague points her to test-failures.md, the worked-example triage reference in Anthropic's On-Call Kit.

That file is organized into five sections, in this order:

1. Symptoms describes how the problem shows up, such as tests failing across unrelated PRs.
2. First checks lists ordered investigation steps.
3. Correlation table holds rows that pair two observations with a usual meaning and a next step.
4. Known causes points to tagged entries in `lessons.md`.
5. Escalation says what merits a page and what merits a business-hours ping.

The layout is the part to reuse. The content under each heading is fictional, and the kit's `oncall-setup` Mine phase drafts real reference files in this same structure from a team's past incidents.